After one large request for plugins failed with `503`, a developer at a tutoring marketplace cut the additions into batches and sent each batch alone. Every call succeeded, yet only the last batch remains.

Splitting was the right idea, and the batch contents were the mistake. In the Claude Tag API, a beta for Claude Enterprise organizations only, a request that adds many plugins to a Claude Tag Bundle and fails with `503` should be divided into several requests. Each request replaces the Bundle's plugin list, though, so a batch sent alone displaces what was there.

The developer starts by reading the list, since a `503` can leave the change stored. The first request then carries the current list plus a few more plugins. The second carries that longer list plus a few more, and so on until all are added.